**What are my options when the forward proxy in front of a Claude Enterprise MCP tunnel does TLS interception, and is anything required regardless?**

You pick one of two: exempt the tunnel client from interception, or inspect all of the stack's connections. Each has its own settings, and some settings apply to both. The proxy has to pass the `anthropic-beta` header unchanged in the requests that the setup component sends to `api.anthropic.com`, and it has to keep the `Authorization` header out of its logs. Exempting the tunnel client doesn't remove these two requirements, so include them in your request to the network team whichever option you take. Organizations that use Tenant Restrictions have further shared requirements.